### Three "Link your Claude…" labels: which is which?

*I keep seeing account, identity and organization. Interchangeable?*

Two of them are, and the third is not. Claude Platform OAuth (beta) has two buttons, and the last word of the label tells you which one a phrase belongs to:

- **Link your Claude account** is for the Claude sign-in button.
- **Link your Claude identity** is also for the Claude sign-in button.
- **Link your Claude organization** is the phrase for the Linked billing button.

So "account" and "identity" go on the link to your back-end route that starts the sign-in, `/auth/claude` in Anthropic's sample. "Organization" goes on the link to the route that starts the Linked billing approval, `/claude/billing/link` in the sample. Claude Platform OAuth is prerelease software that might not be suitable for production use, and its behavior can change during the beta.